**Finding where a Slack conversation with Claude went**

People who were reading a Slack thread need a way to follow it once the discussion has moved. Claude provides one by posting a reply in the old thread that links to the new one. Combined with the back link in the new thread's first message, this ties the two threads together. Claude Tag, the Slack version of Claude, posts this reply as part of the `!fork` command, which moves a conversation from a public-channel thread into a new thread.